Before a university licenses out a new molecule, its technology transfer officer wants to learn who has filed related inventions and who owns them. PatentCore, the patent collection in the Amass Connector for Claude, covers this ground, with one condition to note: it is in Preview. According to the Amass listing in the Claude marketplace, PatentCore holds 16M+ life science patents with full-text search, CPC/IPC classifications, patent families, assignees, inventors and chemical compounds. The assignee and inventor fields bear on the officer's question of who filed and who holds a patent, and the chemical compounds bear on her molecule. The connector's tools for PatentCore are `search_amass_patentcore_records` and `get_amass_patentcore_record`.